Someone waiting for an admin to approve or deny their request to join a Claude Team or Enterprise organization can use a personal account in the meantime, as long as "Restrict organization creation" is disabled. No wait occurs if the organization uses instant approval, since the person is added immediately. Both outcomes follow from a choice offered at signup, join or continue with a personal account, which appears when a work email address matches a discoverable organization. That signup option is provided by organization discovery.